Admin tooling built around an `sk-ant-admin...` key or an OAuth token won't authenticate against an organization on Claude Platform on AWS, because neither credential is accepted there. To call the management endpoints that this platform does offer, such as the workspace endpoints or usage and cost analytics, sign the request with your AWS credentials and send it by way of Amazon's gateway.